# The Organization Plugins API on the Claude Platform

The Claude platform's beta organization API includes a group of endpoints for Plugins, all rooted at `/v1/organizations/plugins`. Five of them act on the Plugin itself: create, get, update, list and delete. Further endpoints nested under a Plugin's path deal with its versions, its installation settings and its shares.

A Plugin made through this API begins with an upload. Sending `POST /v1/organizations/plugins`, the Create Plugin call, with the files of a version produces two things at once: a Plugin owned by the organization, and that Plugin's first version.

Reading comes in two forms. When the ID is known, `GET /v1/organizations/plugins/{plugin_id}` retrieves that one Plugin. To see the whole set, `GET /v1/organizations/plugins` lists the Plugins created under the organization, with the newest at the top. The list is not limited to what the organization itself owns. It draws on the organization's own plugin marketplaces and also on the personal plugin marketplaces of its members.

Ownership has its own type in the API. `BetaPluginOwnerType` has two possible values, `"organization"` and `"user"`, and the related union `BetaPluginOwner` is either a `BetaPluginOwnerOrganization` or a `BetaPluginOwnerUser`. Create Plugin yields an organization-owned Plugin. A separate type, `BetaPluginReach`, has three possible values: `"contained"`, `"privileged"` and `"remote"`.

```
POST /v1/organizations/plugins
GET  /v1/organizations/plugins
GET  /v1/organizations/plugins/{plugin_id}
```